**`options.env` with end-user attributes (TypeScript Claude Agent SDK)**

`options.env` in the TypeScript Claude Agent SDK sets the environment of the Claude Code CLI child process. It replaces the inherited environment entirely, which is why the object spreads `...process.env` first. Adding `OTEL_RESOURCE_ATTRIBUTES` beside the OpenTelemetry exporter configuration attaches the requesting user and tenant to every span and event from that request. `request` is the web framework's incoming request object, and `encodeURIComponent` percent-encodes the IDs.

```typescript
const options = {
  env: {
    ...process.env,
    // ... exporter configuration ...
    OTEL_RESOURCE_ATTRIBUTES: `enduser.id=${encodeURIComponent(request.userId)},tenant.id=${encodeURIComponent(request.tenantId)}`,
  },
};
```